For valuation, fallback credit uses the 5-minute cache write price. The feature, a Claude Platform beta enabled by the `fallback-credit-2026-07-01` header, bills a retry's previously cached tokens as cache reads on the fallback model after the first model refused. As an illustration, retrying on Claude Opus 4.8 replaces 5-minute cache writes at $6.25 per million tokens with cache reads at $0.50 per million, in USD. The read price differs by model.